**Amazon Bedrock when AWS must be the sole processor**

Amazon Bedrock is the provider to use with Claude Desktop on third-party (3P) if your organization needs AWS to be the sole data processor. The 3P mode routes all model inference through a provider you configure, and two of its choices involve AWS. The other one, Claude Platform on AWS, does not meet this need, since users' conversations there are sent to Anthropic and governed by Anthropic's Commercial Terms of Service.